**Linking a workspace entry to its organization entry**

To match a workspace's rate-limit entry with the organization-level RateLimit entry behind it on the Claude API, you need that RateLimit entry's `id`. List Workspace Rate Limits supplies it on each WorkspaceRateLimit object as `rate_limit_id`. If you also need to know which Workspace an entry concerns, for example after collecting entries from several workspaces, the same object states that Workspace's ID in `workspace_id`.